Five minutes before expiry is the point at which the Zoom plugin's in-client OAuth example (in the `zoom-apps-sdk` skill of anthropics/knowledge-work-plugins) renews a user's tokens. The window is written as 300000 milliseconds added to `Date.now()` and compared against `expires_at`, the expiry time saved in the session with the tokens. When that condition is true, the backend calls its `refreshTokens(req)` helper, and afterwards `next()` passes the request along. This logic lives in the middleware `ensureAuthorized(req, res, next)`.

```javascript
// Refresh if expiring within 5 minutes
if (req.session.tokens.expires_at < Date.now() + 300000) {
  try {
    await refreshTokens(req);
  } catch (error) {
    return res.status(401).json({ error: 'Token refresh failed' });
  }
}

next();
```